**Q: I'm new to claude-for-legal. How does the policy-diff skill know what policies we have, and what comes out at the end?**

It reads an index. The policy-diff skill, part of the regulatory-legal plugin, tells Claude to start by loading the policy library index from this file:

```
~/.claude/plugins/config/claude-for-legal/regulatory-legal/CLAUDE.md
```

That index records the policies, their locations and their owners. Claude is then instructed to extract the requirements from the regulation and match them to the indexed policies. The output is a gap analysis organized requirement by requirement, and it says which policy needs updating.